Priya maintains a large logistics codebase and is drafting her team's model budget. She wants to know which Opus model Claude Code picks by default and what it costs.

Claude Code 2.1.280 (September 22, 2026) added Claude Opus 5.5, with the model ID `claude-opus-5-5`, and made it the default Opus model. The release listed it with a 1M context window and a price of $4/$20 per Mtok (million tokens). Cache reads were listed at $0.20/Mtok. That cache-read figure belongs to Opus 5.5 and should not be copied into her budget rows for other models.

To see whether her installed version is 2.1.280 or later, Priya can run:

```bash
claude --version
```